**Q: How many model write-ups does Anthropic link from the Claude Platform docs, and are they hosted on the docs site itself?**

There are 23, gathered on the Claude Platform documentation page titled "Model cards" at https://platform.claude.com/docs/en/resources/overview. Each one gives detailed documentation for a Claude model or group of models. Twenty-one are titled system cards, and the other two, for Claude 2 and Claude 3, are titled model cards.

The page links out to the documents, which are hosted elsewhere. Twenty-two of the links point to www.anthropic.com. The remaining link is a PDF on www-cdn.anthropic.com, the Claude Haiku 3.5 and Sonnet 3.5 System Card. A link checker that validates host names should accept both.